**Recipe: one request, readable advice (Python SDK)**

*What you get.* A Claude Messages API call in which a fast executor model does the task, a higher-intelligence advisor model supplies strategic guidance mid-generation, and your application can read that guidance.

*Ingredients.* The advisor tool is in beta and uses two dated strings that are easy to swap. The beta header, `advisor-tool-2026-03-01`, writes its date with hyphens and must accompany your requests. The tool type, `advisor_20260301`, writes the date as eight digits after an underscore and goes in `tools`, alongside the name `advisor`.

*Method.*

```python
import anthropic

client = anthropic.Anthropic()

response = client.beta.messages.create(
    model="claude-sonnet-5",
    max_tokens=16000,
    betas=["advisor-tool-2026-03-01"],
    tools=[
        {
            "type": "advisor_20260301",
            "name": "advisor",
            "model": "claude-opus-4-8",
        }
    ],
    messages=[
        {"role": "user", "content": "Design a rate limiter in Rust. Keep it brief."}
    ],
)

print(response)
```

The outer `model` names the executor, here `claude-sonnet-5`. The `model` inside the tool definition names the advisor.

*Result.* If the executor consults the advisor, the advice appears in an `advisor_tool_result` block within `response.content` (the field is `Content` in the C# and Go SDKs). You write no loop for the consultation, because it takes place inside this one `/v1/messages` request. The only exception is a turn that pauses mid-call, which you resume by sending a follow-up request.

*Variation.* Setting the tool's `model` to `claude-opus-5-6` also works with this executor, but that advisor returns encrypted advice. The executor can read it and your code cannot, which is why this recipe uses `claude-opus-4-8`.